**The permission relay loop in Claude Code channels**

The relay loop is the sequence that carries a tool approval prompt from Claude Code through a channel server, an MCP server bridging the session to a chat app, and back. It has four steps:

1. Claude Code generates a short request ID and notifies the server.
2. The server forwards the prompt and ID to the chat app.
3. The remote user replies yes or no with that ID.
4. The server's inbound handler parses the reply into a verdict.

Claude Code applies the verdict only if its ID matches an open request. Channels are in research preview.